**Troubleshooting: 403 and 400 responses from Compliance API directory calls**

A nightly job against the Compliance API succeeds on some directory endpoints and fails on others. The status code narrows the cause.

**403 Forbidden on some endpoints only.** Compare the scopes on the Compliance Access Key with what each call requires:

| Call | Required scope |
| --- | --- |
| List Compliance Roles (`GET /v1/compliance/organizations/{org_uuid}/roles`) and Get Compliance Role | `read:compliance_org_data` |
| List Compliance Groups and Get Compliance Group | `read:compliance_org_data` |
| List Compliance Group Members | `read:compliance_user_data` |
| `GET /v1/compliance/organizations/{org_uuid}/user_preferences` | `read:compliance_user_data` |

A key with only `read:compliance_org_data` can page through an organization's role records (`id`, `name`, `description`, `created_at`, `updated_at`) and can list groups, but it lacks the scope for group members. Going from groups to their members takes a key created with both scopes. The same key is refused with 403 by the user preferences endpoint, which returns members' saved **Instructions for Claude** (claude.ai) and **Global instructions** (Cowork). That endpoint is in beta and is available only for Claude Enterprise organizations.

**403 Forbidden everywhere.** Check the key type. An Admin API key (`sk-ant-admin01-...`) is rejected, and only a Compliance Access Key (`sk-ant-api01-...`) is accepted.

**400 Bad Request on the second page of user preferences.** The job probably sent `include_unset` or `user_ids[]` on the first request and then sent only `page`. These two filters must keep the same values on every page, or the call returns 400. Repeat them alongside `page`, and copy the `next_page` token into `page` without altering it. The page size on this endpoint is `limit`, which defaults to 20 and has a maximum of 100.